In Anthropic's Claude for Manufacturing plugin, the customer-inquiry-intake skill treats quantities as a structure. Each quantity break is captured as its own entry, together with its unit of measure. When the customer instead gives a range, such as "500 to 2,000 depending on the program", the skill captures the endpoints and notes that it is a range rather than a set of breaks, because the two ask for different quotes.